A materials-research startup runs long literature investigations on Claude Fable 5.2 (`claude-fable-5-2`) and wants a second model to review the plan partway through. The team lead suggests Claude Opus 5.6 as the reviewer.

Mid-generation review is what the advisor tool provides (beta on the Claude API): the executor model doing the task consults an advisor model for guidance. Opus 5.6 won't work in this pairing, though. Claude Fable 5.2 and Claude Mythos 5.2, built for demanding reasoning and long-horizon agentic work, each accept just two advisors when they execute: `claude-mythos-5-2` and `claude-fable-5-2`.

The team keeps `claude-fable-5-2` in the request's top-level `model` and names one of those two in the tool definition, shown here in Python:

```python
tools = [
    {
        "type": "advisor_20260301",
        "name": "advisor",
        "model": "claude-mythos-5-2",
    }
]
```

Any other advisor yields a `400 invalid_request_error`.